Zoom's Client Authorization (Chatbot) flow, the OAuth flow for Team Chat bots, requires two credentials: a Client ID and a Client Secret. The access token it issues is valid for 1 hour. No refresh token comes with it, so when the access token expires the app requests a new one, as described in the OAuth flows guide of the partner-built Zoom plugin in anthropics/knowledge-work-plugins.